# Worked example: one purge command, two app versions

An admin wants to permanently delete data from the now-closed Claude Science desktop app on two Windows PCs. PC A runs version 0.1.72 and PC B runs version 0.1.73. On both, the data directory, which holds the member's work, is outside the default data folder, `%USERPROFILE%\.claude-science\`. The commands run without a terminal.

**Attempt 1: no confirmation flag**

```
claude-science uninstall --purge
```

PC A deletes the data directory without asking and keeps the default data folder, as 0.1.72 and earlier do when the data directory is outside it. PC B needs a typed `yes`. With no terminal and neither `--yes` nor `--quiet`, it exits with code 4 and removes nothing, including the program.

**Alternative: `--yes`**

```
claude-science uninstall --purge --yes
```

PC A would reject the flag and remove nothing. PC B skips the prompt, deletes the default data folder with everything in it, and keeps the outside data directory.

**Alternative: `--quiet` alone**

```
claude-science uninstall --purge --quiet
```

PC B skips the prompt here too. In 0.1.73 and later, however, `--quiet` without `--yes` keeps the default data folder when the data directory is outside it.

| Version | Deleted by `--purge` | Kept when the data directory is outside the default folder |
| - | - | - |
| 0.1.72 and earlier | Data directory, wherever it is | Default data folder |
| 0.1.73 and later, confirmed or with `--yes` | Default data folder | Data directory |

A purge that goes through also removes the program and permanently deletes `%LOCALAPPDATA%\ClaudeScience`.